An agency ships white-label research assistants, each under its own web address. While publishing the latest one, a developer reaches the step that normally hands over a DNS value to copy and finds only a message saying that the organization already has 20 domain names.

This is the **Prove your domain** dialog box for a Linked billing app, the Claude Platform OAuth beta feature that lets customers link their organizations and be billed for Claude API usage. Sometimes the Claude Console shows a message there in place of a record, and the one about 20 domain names is an example.

Whatever the message says, the developer can't continue until the issue it describes is resolved. Anthropic support can help and is reachable through https://support.claude.com/en/articles/9015913-how-to-get-support.